**People keep mentioning a "worker" for Claude Managed Agents. What is it, and what does it do?**

A worker is a program that you run on your own infrastructure when you use a self-hosted sandbox with Claude Managed Agents (beta). It is the part that executes things.

The work is split this way. Claude stays on Anthropic's side and determines which tool to call next. Your worker carries out the agent's bash and file tool calls on your machines, then sends each result back. For example, when Claude chooses to run a shell command, the command executes on your host and its result returns to Anthropic's side.

Bash and file operations aren't the limit, because a worker can serve custom tools as well.